**Leaving claude.ai/code while Claude is working**

You can submit a task at claude.ai/code, shut the browser tab or go to another page, and the work carries on. Claude completes the task it is on in the background, after which the session sits idle. This is normal behavior for a Claude Code cloud session, so leaving the page isn't a way to stop one. When you want a session out of your list, go to the sidebar, where you can hide it by archiving it or choose to delete it.